# Timing and Order in Zoom Video SDK for Windows

Several failures in Zoom Video SDK Windows applications come from making a call at the wrong moment. The troubleshooting guide in the partner-built Zoom plugin (repository `anthropics/knowledge-work-plugins`) describes cases where a call comes too early, too often or out of sequence.

Audio control is an example of acting too early. The guide traces the "Cannot mute/unmute" problem to controlling audio before it has connected. The remedy is to wait for the `onUserAudioStatusChanged` callback and check the connection flag:

```cpp
void onUserAudioStatusChanged(...) override {
    if (user->getAudioStatus().isAudioConnected) {
        // Now safe to mute/unmute
    }
}
```

Shutdown is an example of sequence. When an application crashes on exit, the guide names an incorrect cleanup order as the cause. The application first calls `sdk->leaveSession(false)` if `sdk->isInSession()` is true. It then waits for the `onSessionLeave` callback, processing messages in the meantime. Only after that does it call `sdk->cleanup()`, and `DestroyZoomVideoSDKObj()` comes last.

The guide closes with four quick fixes, and the middle two concern timing as well:

1. When callbacks don't fire, add a message loop.
2. For error 2, subscribe in `onUserVideoStatusChanged`.
3. For error 8, add `Sleep(200)` between calls.
4. For an abstract class error, implement all 80+ delegate methods.

Error 2 (`Internal_Error`) often means that video is not ready yet, and error 8 (`Call_Too_Frequently`) means that an API was called too often. The first fix connects to the audio and shutdown cases, since both wait on a callback.